`FAIL` at the start of an `auth` line in a Claude Enterprise MCP tunnel client's `doctor` output means the forward proxy check didn't pass. The first response is to rerun the command, because a deployment at Anthropic can produce a brief failure. On a second failure, check the forward proxy's address and its settings, and look up the message among the tunnel client errors.